**Worked Example: Commission Reconciliation with `build-agent`**

An insurance agency's carrier commission reconciliation is one of the workflows that the `build-agent` skill, in Anthropic's Small Business plugin, says no catalog can cover. A septic contractor's permit routine is the other case it names. The skill lets such owners build the workflow themselves, which spares the plugin from shipping one for every industry.

**Getting the account.** Suppose the agency owner has not performed the task in the conversation and says only, "I reconcile commissions." The skill tells Claude to ask for a concrete description of the last time it was done, since real specifics tell more than an abstraction. A better answer is: "last Tuesday I pulled the carrier file, matched it against what we'd booked, and chased six discrepancies." The file `reference/capture.md` covers how to fill in the picture without interrogating the owner.

**Sorting the parts.** Each part of the task then goes into one of three categories.

- *Fixed* covers the sequence, the sources, the output format and the rules. Here the order of pulling the file, matching it against bookings and chasing discrepancies stays the same.
- *Varies* covers dates, names, amounts, which file and which customer. "Last Tuesday" and the count of six belong to one occasion only.
- *Judgment* covers the parts where the owner decides, and these become approval gates, where the skill asks before going on.

The reason for the sort, in the skill's words: "A skill that hardcodes last Tuesday's specifics only works on last Tuesday."

**Choosing the words.** Because this owner says "the carrier file," the new skill says carrier file too. The `build-agent` skill rejects generic business language on the grounds that owners will not trust unfamiliar vocabulary to run unattended.